Fast Mode cannot be assumed to work wherever Claude Sonnet 5.6 and Claude Opus 5.6 are offered. The deciding check is the Fast Mode page: if it lists the option for the platform in use, the request may ask for it, and otherwise the request is rejected with a 400. A team that deploys one codebase to several platforms should run that check for each of them before sending `speed: "fast"` to either model.